Say you installed your Claude Enterprise MCP tunnel stack under a name of your own choosing. While you move that install to a new connect token, swap your name into every step and command, and keep doing so when a link leads to another page of instructions. The text to replace is `mcp-tunnel`, the install name that the procedure assumes. Helm commands likewise expect the values file to be `values.yaml`, and both assumptions yield only to a step that states something different.